Admin access is the prerequisite for linking an internal organization, the one for staff use of Claude, under Enterprise Frontier Safeguards (EFS, in beta). The person who links must be an admin of the organization that carries customers' traffic and of every organization linked to it. Someone who is an admin of the internal organization alone asks an admin of both organizations to make the link, even when customers already have EFS. That person can then set up EFS in the Claude Console. The link can't be undone.